Set the session aside and move to the next one: that is how a Compliance API export of local sessions (those run on users' machines) should react when a single session's retention setting cannot be evaluated. Note the ID, finish the other sessions, and revisit it on a later run with a fresh messages walk that omits `page`, since the earlier cursor lasts only 24 hours from the first page. The trigger is a 503 from the retrieve or messages endpoint mentioning retention overrides `for this session`.